Stitching code is the least loved part of a tool that writes test suites for an old accounting codebase. Claude Opus 4.6 produces each suite in pieces, and a script glues them together, because a single reply stops before the largest suites are complete.

The ceiling depends on which API carries the request. On the synchronous Messages API, Claude Opus 4.6 (`claude-opus-4-6`) returns at most 128K output tokens. On the Message Batches API, the same model supports up to 300K output tokens. The larger limit is in beta, and it applies only when the batch is sent with this beta header:

```text
output-300k-2026-03-24
```

A suite of around 200K tokens is too big for one synchronous response but within the batch limit, so those jobs can move to Message Batches with the header and skip the gluing. Anything above 300K tokens still has to be split.